Beatriz, a product manager who codes occasionally, has followed every setup step for a course chatbot. She wants a quick sign that it works before she invests an evening in the next lessons.

The MCP chatbot project in the Claude Academy course "Claude with Google Cloud's Vertex AI" has a simple check. From the project directory, she runs `uv run main.py` with UV (recommended) or `python main.py` with standard Python. A chat prompt should appear. She then asks a simple question such as:

```
what's 1+1?
```

Asking it verifies that everything is working correctly. A simple question suits this stage because the starter, `cli_project.zip`, includes basic chat functionality with Claude, while the MCP server capabilities and document management features are added later in the course.